Before a screen-share with her co-founder, the developer of an escape-room hint bot wants a list of decisions they'll face when deploying a Claude model on Azure, and which one is permanent.

For Claude in Microsoft Foundry, with the **New Foundry** toggle on, selecting **Deploy** and then **Custom settings** on a model card opens a pane with three settings:

- **Deployment name:** starts as the model ID, such as `claude-opus-5-6`, and can be customized, for example to `my-claude-deployment`. It cannot be changed after creation.
- **Model version:** determines the hosting option, Hosted on Azure or Hosted on Anthropic. Each version in the dropdown is labeled with its option.
- **Region scope:** **Global**, or **Data Zone** if the deployment is hosted on Azure.

They should agree on the name beforehand, since it is fixed and becomes the `model` value in every request to that deployment.